`GET /v1/compliance/organizations/{organization_id}/security_posture` in the Compliance API has a small set of side effects. It keeps no copy of the result it returns, and it ends none of the attestations on the organization's security controls. What it can create is a single `compliance_api_accessed` activity. That record appears when the request uses a key for the parent organization, or a key for a single organization on Claude Enterprise, passes the key, scope, and version checks, and carries no query parameter.